# Copyright complaints about Claude users

A rightsholder is a person or organization that owns the copyright in a work. When a rightsholder believes that someone using Claude is infringing that copyright, the remedy Anthropic offers is a notice of alleged infringement: a claim sent to Anthropic that identifies the work and the disputed material.

## Legal basis

Anthropic responds to these notices with appropriate action under the U.S. Digital Millennium Copyright Act (DMCA) or applicable local copyright laws, as well as the EU Digital Services Act. The process is therefore tied to more than one legal regime, and the DMCA is only one of the laws named.

## Possible consequences for the user

The action Anthropic takes can reach a user's account. In appropriate circumstances, the accounts of repeat infringers may be restricted or terminated. This is stated as something the action may include, with the qualifier "in appropriate circumstances", so it is a possible outcome and not the automatic result of a notice.

## Communication with each side

Two parties hear from Anthropic during the process.

The person who filed the notice can expect three things where possible: a confirmation that the notice arrived, a review of it, and word of the decision.

The Claude user named in the complaint is contacted if Anthropic acts on the report and is able to identify that user. The notification gives the reasons for the action. Anthropic may also tell the user the name of the rightsholder and which work the report identified, so a filer should not assume that these two details stay hidden from the person reported.